"Sign-up failed: Failed to enable OutboundWebIdentityFederation" is a banner that can appear in the AWS Console on the first submit of the Claude Platform on AWS sign-up page. It can show up because the IAM enablement may need a moment before taking effect. If you see it on that first attempt, click **Continue** a second time.